**What does the JSON look like after canceling a batch on Claude's Message Batches API? I'm writing a parser and want to know which fields can be empty.**

Here is an example response from the cancel endpoint:

```json
{
  "id": "msgbatch_013Zva2CMHLNnXjNJJKqJ2EF",
  "type": "message_batch",
  "processing_status": "canceling",
  "request_counts": {
    "processing": 2,
    "succeeded": 0,
    "errored": 0,
    "canceled": 0,
    "expired": 0
  },
  "ended_at": null,
  "created_at": "2024-09-24T18:37:24.100435Z",
  "expires_at": "2024-09-25T18:37:24.100435Z",
  "cancel_initiated_at": "2024-09-24T18:39:03.114875Z",
  "results_url": null
}
```

In this example, `processing_status` is `canceling` and `cancel_initiated_at` holds a timestamp. Two fields are still `null`: `ended_at` and `results_url`, so your parser has to accept null values for them. The `request_counts` object, which tallies requests by state, still lists both requests under `processing`, with `canceled` at 0. Poll the batch until `processing_status` is `ended` before reading results.